**Multi-Region by default: will our standard key template work?**

*Every KMS key our team provisions comes from one template that makes multi-Region keys. I assumed Claude would take one like any other key.*

It won't. Anthropic rejects multi-Region keys for customer-managed encryption keys (CMEK), the feature that lets a Claude Platform on AWS workspace use your own AWS KMS key. Create a key with these four settings:

- **Key type:** Symmetric
- **Key usage:** Encrypt and decrypt
- **Key material origin:** KMS
- **Regionality:** Single-Region key

In the AWS KMS console, all four are on the **Configure key** step, and the last two sit under **Advanced options**. Compare your template against the whole list, since regionality is only one of the required values.